# Decision guide: which credential source to use with the Anthropic Rust SDK

The Anthropic Rust SDK can take its credential from code or from the environment. Pick the case that matches your situation.

**You are working on your own machine and want to use your login.** Run `ant auth login`. `ant` is Anthropic's command-line tool, and by default this command saves your login to the active profile. The builder's `build` method falls back to that profile when it finds nothing earlier.

**You want one specific profile.** Put its name in `ANTHROPIC_PROFILE`. Expect `ConfigError::Credentials` from `build` if the profile cannot be used.

**Your program runs with an identity token.** Use a workload identity (`credentials::WorkloadIdentity`). The search selects it only when `ANTHROPIC_FEDERATION_RULE_ID` and `ANTHROPIC_ORGANIZATION_ID` are set together with either `ANTHROPIC_IDENTITY_TOKEN_FILE` or `ANTHROPIC_IDENTITY_TOKEN`.

**You want the code to decide, with no search.** Set a credential on the builder. The named profile, the workload identity and the active profile are then not searched.

**Several of these are configured at once.** Provided that neither `ANTHROPIC_API_KEY` nor `ANTHROPIC_AUTH_TOKEN` is set and nothing has switched the search off, `build` takes the first match:

| Priority | Credential |
|---|---|
| 1 | Profile named by `ANTHROPIC_PROFILE` |
| 2 | Workload identity from environment variables |
| 3 | Active profile |

A saved `ant` login in the active profile therefore loses to a complete set of workload identity variables, and both lose to a named profile.